Rate limits across the Claude API were raised on June 26, 2026. Claude Sonnet and Claude Haiku limits were matched to Claude Opus at every usage tier, and the tiers themselves were consolidated into Start, Build, and Scale. Most organizations moved to a higher tier, and none received lower limits than before. No action was required. The tier and current limits could be viewed in the Claude Console at platform.claude.com/settings/limits.